**Q: Reasoning summaries from Claude Sonnet 4.6 clutter our chat logs. I didn't ask for them. How do I get rid of the text but keep the thinking?**

They appear because `thinking.display` defaults to `"summarized"` on Claude Sonnet 4.6. Claude Opus 4.6, Opus 4.5 and Haiku 4.5 share that default. Set `display` to `"omitted"` to keep thinking text out of responses:

```json
"thinking": {"type": "adaptive", "display": "omitted"}
```

Claude Opus 4.5 and Haiku 4.5 reject `"adaptive"`, so on those models put `display` beside `"enabled"` and its required `budget_tokens`. The thinking blocks then hold empty text. What Claude generates, what you're billed and the signature all stay the same, and a stream starts the answer sooner because it sends no thinking text.